# Which organizations can read project tag keys over the API

Reading a claude.ai project tag key programmatically is open to eligible Claude Enterprise organizations, and the capability is still in beta. Eligibility is a real condition: when an organization has no access to project tags, its request is answered with `404`. The beta in question is the Claude API's Admin API for project tags, and the call that retrieves an individual tag key within it is Get Project Tag Key, at `GET /v1/organizations/apps/project_tag_keys/{project_tag_key_id}`.